**Worked example: a long memo on Claude Sonnet 5.5 with `between_tools`**

A user asks an application built on the Claude API for a written adjudication memo on a claim and watches the screen while it is produced. Two delays matter: time to first token (TTFT), the wait before any response appears, and time to last token (TTLT), the wait for the complete response.

Part of that wait is thinking, the reasoning a model writes before and between its answers and tool calls. Thinking accounts for a large part of a model's capability, so cutting it is a trade for situations where speed outranks accuracy. The lowest thinking setting on Sonnet 5.5 is this one, which works only at `high` effort or below:

```
thinking: {"type": "between_tools"}
```

It skips the thinking that precedes a reply's first output and retains a lighter amount between tool calls.

The Claude Cookbook's latency guide (November 2, 2026) streamed such a memo five times per setting on Sonnet 5.5 at `high` effort:

| Thinking | First text on screen | Done | Decisions right |
|---|---|---|---|
| Adaptive | 15.8s | 33.9s | 5/5 |
| `between_tools` | 0.5s | 23.2s | 3/5 |

The memo finished 10.7 seconds earlier with `between_tools`, but two of the five decisions were wrong. The setting can therefore limit TTFT and TTLT on reasoning-heavy tasks that a user waits on, as long as you check accuracy on your evals.

The gain appeared because a long written reply would otherwise have opened with a long think, about 1,900 tokens in this test. An agent whose replies always begin with a lookup has no up-front thinking to skip, and `between_tools` saves it no time.